**Advisor nudge: three ways to limit unneeded consults**

Sending the nudge, a user message reminding an executor model to call Claude's beta advisor tool, raises the call rate and can push trivially simple tasks into a consult they do not need. The remedies depend on the setup:

- **Mixed simple and complex tasks:** consider raising `NUDGE_TURN`, the application constant for the turn the reminder precedes, from 2 to 3, so two-turn tasks finish first.
- **A complexity signal already computed:** gate the nudge on it.
- **Restraint language in the system prompt**, such as "reserve the advisor for genuine uncertainty": skip the nudge entirely, because the two instructions conflict.